"Nothing reaches LinkedIn until you grant Claude permission to schedule or publish." That commitment comes from Taplio, in the listing for its plugin on the Claude marketplace. It makes the user's permission the condition for both actions, scheduling and publishing. A user who prefers to hold off can leave drafts waiting in Taplio, while one who is ready can simply ask Claude to schedule them.